**How much detail goes in the workflow template? Is "monthly reports" enough?**

It isn't. When you fill out a workflow improvement planning template for Claude in Claude.ai, be specific about frequency and volume. Instead of "monthly reports," write something like: "15-page donor report, created by 5th of each month, typically takes development director 8 hours, uses data from 3 different spreadsheets." That description states the size of the output, the deadline, who does the work, how long it takes, and how many data sources feed it. Specifics like these help Claude design a solution that matches your actual scale.